A QA analyst named Ingrid must draft test cases for everything a user can do to a project in Canopy, and she needs the exact routes.

Canopy is the JIRA-like app specified in `prompts/canopy/BUILD_PLAN.md`, part of the archived repository anthropics/riv2025-long-horizon-coding-agent-demo. Its route map, `shared/src/endpoints.ts`, pairs routes with Zod schemas and defines five project endpoints:

- `createProject`: POST `/projects`
- `listProjects`: GET `/projects`, with `PaginationSchema` as the query and an array of `ProjectSchema` as the response
- `getProject`: GET `/projects/:id`
- `updateProject`: PUT `/projects/:id`, with body `UpdateProjectSchema`
- `deleteProject`: DELETE `/projects/:id`

Two routes use the collection path and three take the project's id. For the listing test, Ingrid can vary the fields of `PaginationSchema`: `page`, `limit` (1 to 100, default 50), `sortBy` and `sortOrder`.